**Strict tools: still capped at 20 per request?**

That cap applies to Claude Sonnet 5.5. On Claude Sonnet 5.6, a single Claude API request can have 256 strict tools, meaning tools that use strict tool use, where the schema is enforced on tool calls. The increase is part of the higher schema complexity limits that Claude Sonnet 5.6 has compared with Claude Sonnet 5.5.

The number depends on the model that receives the request. A request with 100 strict tools is within the Claude Sonnet 5.6 limit of 256 but above the Claude Sonnet 5.5 limit of 20, which matters if your application uses both models.